**Share** at the top of a Claude Code cloud session or Remote Control session (a local session continued from another device) produces a link that lets other people read the conversation. Two things can stop it from working at the outset: the organization has turned sharing off, or the server refuses that particular session. Success at the moment of sharing is also not permanent, because a link that was created and sent can later stop opening for its recipients.